Submitting a new proposal to the Model Context Protocol (MCP) specification repository, `modelcontextprotocol/modelcontextprotocol`, means opening a pull request titled `sep: <description>`, such as `sep: propose task cancellation`. People outside the `modelcontextprotocol` GitHub organization have the sponsor or the working group's leads open it for them, with credit as author. The pull request contains the Specification Enhancement Proposal (SEP) as a filled-in file named `seps/0000-<slug>.md`, which begins as a copy of `seps/TEMPLATE.md`.